**What does a human-in-the-loop approval loop for tool calls look like in Claude Managed Agents? TypeScript, please.**

Read the session's event stream, pick out tool-use events marked `ask`, and answer each with `user.tool_confirmation` through the beta sessions API:

```ts
const stream = await client.beta.sessions.events.stream(session.id)

for await (const event of stream) {
  if (
    (event.type === 'agent.tool_use' || event.type === 'agent.mcp_tool_use' || event.type === 'agent.custom_tool_use') &&
    event.evaluated_permission === 'ask'
  ) {
    await client.beta.sessions.events.send(session.id, {
      events: [{
        type: 'user.tool_confirmation',
        tool_use_id: event.id,
        result: (await approve(event)) ? 'allow' : 'deny',
      }],
    })
  }
}
```

`approve()` is a function you write yourself. It can ask a person or apply a rule of your own. When the client runs unattended, have it deny the call.